**Default model, but let users override it**

*Our app builder uses Claude to generate projects that call an LLM. We want Claude Opus 5.6 as the standard pick, yet some customers ask for something else. Won't a default lock them in?*

It doesn't have to, because the instruction can carry its own exception. The phrase "unless the user requests otherwise" leaves the choice open, while the second sentence supplies the exact string. With the Python SDK:

```python
client = anthropic.Anthropic()

message = client.messages.create(
    model="claude-opus-5-6",
    max_tokens=1024,
    system=(
        "When an LLM is needed, please default to Claude Opus 5.6 unless the user "
        "requests otherwise. The exact model string for Claude Opus 5.6 is claude-opus-5-6."
    ),
    messages=[{"role": "user", "content": "Build a small app that summarizes notes."}],
)
```

To standardize on another model, put in that model's name and model ID.